**Putting a vendor's AI usage on an existing bill**

A procurement specialist's company already pays Anthropic for Claude. Now a team is adopting an internal app platform that also runs on Claude, and she asks whether that usage can be charged by Anthropic as well.

If the platform is Major, a partner product on the Claude Marketplace, it can, through linked billing. This feature is in beta. It has one stated condition: Anthropic must bill the company's Claude Platform organization directly. A customer who meets that condition can link the organization in Major, and Anthropic then bills the customer for the Claude usage that happens in Major.

Her steps are to confirm that the company's Claude Platform organization is billed directly by Anthropic, and then to link that organization in Major. The link covers Claude usage; any subscription Major charges is billed separately.